While adapting the Claude for Financial Advisors plugin, a consultant named Wei sketches one helper that would handle several unrelated chores at once. Before writing it, he checks how the project expects such helpers to be shaped.

Anthropic's contributing guide calls these agents, and his all-purpose design does not fit. Each agent has a single, narrow job, so Wei would split his idea into separate agents. Every one is a Markdown file of its own at this path:

```
agents/<name>.md
```

An agent must also state which connectors it reads from. Connectors are the plugin's links to third-party systems, declared in `.mcp.json`. For each file Wei writes, then, there are two things to settle: the one task it performs, and the connectors it names as the ones it reads.